Who a Claude Enterprise member is, what limit they have, where it came from and how much they have spent can all be read in one Spend Limits API row. Identity is in `scope` and in `actor`, a `user_actor` with `user_id`, `name`, `email_address` and `deleted`. The limit is described by `amount`, `currency`, `period` and `spend_limit_id`. Its origin is `source`, for example `{"type": "seat_tier", "seat_tier": "enterprise_standard"}`, and spend is `period_to_date_spend`. These rows fill `data`, one per current member, next to `next_page` in the response of `GET /v1/organizations/spend_limits/effective`, which requires `read:spend_limits`.